**Q: I've got `Claude Code couldn't read <path>, which another account owns`. There was material in that file I wanted. Can I still get it, and is there any rush?**

You can, and there is a time limit. The message also tells you where the file went: look for the path printed after the words `It moved the file to`. Use `sudo` to read the file at that new path, since a different account owns it.

Copy whatever you need soon. Claude Code's retention sweep deletes the moved file, so that location is only a temporary home for it.